`429`, `409`, `500` and `503` each have their own retry rule in the Claude Tag API, a beta limited to Claude Enterprise organizations. For `429`, wait as many seconds as the `retry-after` header gives, then resend. For a `409` that carries no error code, read the resource again and resend the change only if it's still needed. For `500` or `503`, resend the request unchanged, with exponential backoff and a cap on attempts. That last rule doesn't cover requests that create a Claude Tag Bundle or that target a Bundle's repositories or plugins.